**How do I let Claude look at my Google Drive files and Slack messages without pasting everything in?**

Use Connectors. A connector gives Claude access to your tools and the data in them, and connectors cover Google Drive, GitHub, Slack, Microsoft 365, and any MCP server. For your case, that means connecting Google Drive for the files and Slack for the messages. Connectors are the feature to reach for whenever the goal is for Claude to see something of yours, whether that is files, Slack messages, a calendar, or a codebase. If the tool you rely on isn't one of the named services, it can still be connected when it is available as an MCP server.